**One of our customers is on Google Cloud and is creating their own key for our Enterprise Frontier Safeguards setup. Is the organization label enough, and what should I ask them to return?**

The organization label alone is not enough. For a customer-held Google Cloud KMS key under Enterprise Frontier Safeguards (EFS) on Claude Platform, the customer follows Anthropic's Google Cloud KMS guide and, at the step that adds the organization label, adds a second label named `anthropic-efs-user-profile`.

Its value is the customer's user profile ID converted to lowercase. For example, `uprof_011CZkZCu8hGbp5mYRQgUmz9` becomes `uprof_011czkzcu8hgbp5myrqgumz9`. Ask them to send back the key's full resource name, which you then use to register the key with Anthropic.